**Does the prompt that tells the simulation agent what to build change per trial, or is it the same text every time?**

Both, in a sense. In the Clinical Trial Forecast skill from Anthropic's anthropics/life-sciences GitHub repository, the simulation brief (`prompts/sim_brief.md`) is a fixed template whose placeholders are filled in for each forecast. Seven values vary: the model to build, the definition of technical success, the indication, the asset, the report goal, the decision and the number of simulations. The header of the template looks like this:

```
Model: {{target_description}}.
Technical success: {{success_definition}}.
Project: {{indication}} · asset: {{asset}} · report goal: {{goal}} · decision: {{decision}}.
```

The simulation count appears later in the template as `{{n_sims}}`, inside the command that runs `simulate.py`.